**Tidying thirty files without breaking anything**

Ingrid, a data journalist, has collected about thirty Claude Code helper definitions in one flat folder. She wants to sort them by purpose but worries that moving a file will change what she has to call it.

She can sort freely. The helpers are subagents, and Claude Code scans both `.claude/agents/` (project scope) and `~/.claude/agents/` (user scope) recursively, so it finds definitions inside subfolders like `agents/review/` or `agents/research/`. In these two scopes, the subdirectory path has no effect on how a subagent is identified or invoked. Identity comes solely from the `name` field in the file's YAML frontmatter.

A file with `name: source-checker` that moves into `~/.claude/agents/research/` is therefore still `source-checker`. Plugins differ: there a subfolder becomes part of the identifier.